**Q: How do I make my mod's `session.start` hook run in a Claude Code mod test?**

A: Register the stubs, then fire the event. A stub is a hook registered with `on` that answers in Claude Code's place, and the test's `$` fires events. In a TypeScript test for `claude plugin test`:

```typescript
on('session.start', () => ({ cwd: '/work' }))
on('command.register', () => ({ value: undefined }))
await $.session.start({ surface: 'terminal', isInteractive: true, cwd: '/work' })
```

The first stub answers the event after your hook passes it on with `next(e)`. The second answers `$.command.register`, and you need it if your hook makes that call. The last line fires the event, which runs your hook. Both stubs must be registered before the first call on `$`.